**A consultant scopes a proposal for two clients**

An independent developer wants to sell the same small tool to a law-office software vendor and a brewery: a script that keeps Claude's permitted and forbidden hosts in sync with a spreadsheet. Before quoting, she needs to know whether both clients can run it.

The script would use the Claude Tag API to manage domain entries, the allow and block rules for hosts that live in a Claude Tag Bundle. That API, domain entry operations included, is open to Claude Enterprise organizations only. The software vendor is a Claude Enterprise organization and qualifies. The brewery is not one, so the tool can't be offered there.

Her proposal should also state that the API's status is beta. The beta header that identifies it is:

```
experimental-claude-tag-2026-10-21
```